**Q: I saw a Figma plugin in the Claude plugin marketplace. What is it actually for?**

The Figma plugin listed in the Claude plugin marketplace on claude.com connects Claude Code directly to your Figma design files. Its stated purpose is to bridge the gap between design and development. The listing's short description reads: "Figma integration: access design files, extract components, read tokens, translate to code. Bridge design-development gap." With the connection in place, Claude Code can work from the design files themselves when you ask it to build something. One of the listing's example prompts is "Extract the color variables from this design file", a request that depends on Claude Code having access to the Figma file.